One minute, 5 minutes and 1 page are the three lengths at which a researcher should be able to convey a project compellingly, according to a checkpoint in the Bio-Research plugin's scientific-problem-selection workflow, which also asks whether all the pieces cohere. In the same phase, the researcher collects communication examples from leaders in the field, key papers for each section and the integrated plan's final references, a search called Literature Integration Point 6. Both belong to Skill 8 of Anthropic's workflow, Integration and Synthesis.